**Q: I review manuscripts and I'm worried about references made up by AI. What does Scholar Sidekick compare when it verifies a citation?**

The `verifyCitation` tool in Scholar Sidekick, an MCP plugin in the Claude marketplace, cross-checks the title given in the citation against the resolved record at the cited identifier. In other words, it looks up what the identifier really points to and compares that record with the title the author cited.

The purpose is to detect the AI-driven fabrication pattern documented by Topaz et al. (Lancet 2026). According to the Scholar Sidekick listing, the dominant pattern is a real DOI paired with an invented title, which simple identifier resolution cannot catch. `verifyCitation` is a single-citation check and examines one reference at a time.